On Kubernetes there is no recovering session files that are lost when self-hosted Claude Managed Agents 0.16.x or earlier starts up in a rollback, since only Docker Compose allows it. Copying the needed files in advance is the protection for anyone returning to those releases. The copy fits into the planned downtime, after clients have been stopped, running sessions have finished if they could, and self-started workers have been shut down. These are the opening moves of redeploying the old release.